`<database>_restored` is the second database that a backup gets loaded into when you restore self-hosted Claude Managed Agents. It keeps that name until the swap, which consists of two renames. The current database is renamed first, to `<database>_upgraded`, and it remains on disk. Next, `<database>_restored` is renamed to `<database>`. Because the restored data ends up under the original name, the connection settings that you already have continue to work.